The `error_code` value inside `error.details` is what code calling the Claude Messages API should inspect when an HTTP 429 arrives. If it equals `enforced_spend_limit_reached`, the organization has crossed the monthly spend cap of its usage tier. The error type gives no such signal, since a spend-cap 429 and an ordinary rate-limit 429 both report `rate_limit_error`. This Python function checks a parsed JSON response body:

```python
def is_spend_cap(body: dict) -> bool:
    details = body["error"].get("details") or {}
    return details.get("error_code") == "enforced_spend_limit_reached"
```